**Once `session.status_idle` fires on a Claude Managed Agents session, the output files are guaranteed to be listable, right? I'm planning to treat an empty list as "the agent produced nothing."**

Not on the first attempt. A brief indexing lag of roughly 1-3 seconds separates the `session.status_idle` event from the moment the session's output files appear in `client.beta.files.list`. An empty result right after the event can mean indexing hasn't caught up, so retry once or twice before drawing a conclusion. In TypeScript:

```typescript
import { setTimeout as sleep } from "node:timers/promises";

const listFiles = () =>
  client.beta.files.list({
    scope_id: session.id,
    betas: ["managed-agents-2026-04-01"],
  });

let files = await listFiles();
for (let i = 0; i < 2 && files.data.length === 0; i++) {
  await sleep(2000);
  files = await listFiles();
}
```

The 2-second pause is an example value within that lag window.